An energy utility deploys its outage-map tools through Argo CD, including a Claude Enterprise MCP tunnel whose domain was wrong. The correction went through last week, yet automated sync is still switched off for the tunnel. Nobody undid the temporary changes made at the beginning of the repair.

With Argo CD, correcting a tunnel domain or ID starts with two preparations. Automated sync is turned off first, because it deploys each edit immediately. Then the current value of `setup.skip` is recorded and the setting is changed to `false`.

The last cleanup step reverses both. The utility's engineer sets `setup.skip` back to the recorded value and turns automated sync on again. This comes after the rest of the cleanup: revoking setup tokens, handling credentials on the wrong tunnel if one was involved, and deleting the old connect token Secret if it was replaced.